**How does Claude add, change or delete markup in the pdf-viewer plugin, and does it have to work out rectangles by hand to highlight a phrase?**

The `interact` tool in the view-pdf skill, from Anthropic's anthropics/knowledge-work-plugins repository, has four annotation actions:

- `add_annotations` adds markup.
- `update_annotations` modifies existing annotations, and it requires both the id and the type.
- `remove_annotations` deletes annotations given an array of ids.
- `highlight_text` automatically finds text from a query and highlights it.

Manual rectangles aren't needed to highlight a phrase. The skill prefers `highlight_text` over manual rects for text markup, and that action locates the text itself from the query.